**Multi-turn conversations with Claude on Amazon Bedrock**

A multi-turn conversation is an exchange of several messages in which later messages depend on earlier ones. On Amazon Bedrock, holding one with Claude takes two things from your code. First, it manually maintains a list of all messages in the conversation. Second, it provides that entire list with each follow-up request. Both steps fall to the application because neither Bedrock nor Claude stores messages between API calls.